**Starting /eval-builder**

`/eval-builder` is the beta Claude Code command, announced on December 14, 2026, that shows which past bugs `/code-review` would have caught. A developer starts it from the repository root, meaning the top-level directory of the repository, by running this command in Claude Code:

```
/eval-builder
```

From there, the command helps build a test set out of old pull requests.